**Q: We completed Connect GitHub during Claude Tag setup, so Claude has our repos now, right?**

Not yet. In the setup flow for Claude Tag, which is Claude working in your team's Slack channels, the Connect GitHub step only installs the Claude GitHub App. Granting repositories is a separate action that you take afterward on the Claude Tag admin page, found at claude.ai's Organization settings › Products › Claude Tag. A grant can apply to all of Slack, to a workspace, or to a single channel. Choose the level with care, because narrower scopes only ever add: repositories granted for all of Slack or for a workspace also apply in the channels beneath it.